**`permissions.defaultMode` in a project's `.claude/settings.json`**

`permissions.defaultMode` in a project's `.claude/settings.json` decides which permission mode every Claude Code terminal session in that project starts in. Two values don't take effect there: `auto` and `bypassPermissions`. Terminal sessions honor all the others, such as `plan`:

```json
{
  "permissions": {
    "defaultMode": "plan"
  }
}
```

The setting doesn't reach the Claude Code VS Code extension, which ignores project settings when it picks a starting permission mode.